**If an event says `"allow"`, the server inspected that call and found it safe, right?**

Not necessarily. On a Claude Managed Agents (beta) tool-use event, `evaluated_permission: "allow"` has two possible origins, recorded in the `evaluation` object.

With `{"type": "always_allow"}`, the resolved policy was `always_allow`, which runs calls without a check. With `{"type": "auto", "evaluated_permission": {"type": "allow"}}`, the server evaluated the call under the `auto` policy and allowed it. That second form has no `reason_code`, because `auto` records one only for `ask` and `deny` outcomes.

Some stored events predate the `evaluation` field and omit it. Treat such an event as `always_allow` when it shows `"allow"`, and as `always_ask` when it shows `"ask"`.